After a week of leave, a site engineer named Tomás comes back to a renovation project that kept moving without him. His team held several short check-in meetings while he was away. He needs to learn what was settled and which jobs are still waiting on someone.

If those meetings are in his Spinach AI history, the Spinach AI plugin in the Claude marketplace addresses this. According to its listing, the plugin gives access to summaries, key decisions and action items from team syncs, meaning a team's catch-up meetings. The listing also says users can ask Claude questions about recent discussions, track open tasks and recall specific project details. With the plugin added, Tomás could ask Claude what was decided about the delivery schedule, then ask which action items remain open.